# Is batch processing stable on my platform, with my Claude model?

On Claude Platform on AWS, on Claude Models on Google Cloud (Anthropic managed), and on the Claude API, batch processing of Messages requests has stable status. For the model, the test is whether it is active, since every active Claude model can be used in a batch; `claude-opus-4-8` and `claude-haiku-4-5-20251001` are among those supported. The feature providing this asynchronous processing is the Message Batches API.